Bench scientists, computational scientists and clinical scientists in the life sciences share one course on Claude Academy. Previous experience with AI is not a condition for taking it, which makes it open to a working researcher who is entirely new to AI. That course, still in beta, goes by the name AI Fluency for Scientists.